Parking operators upload meter-fault logs to a maintenance app, and Claude returns a repair code for each line. Nobody types a prompt. The developer keeps the storage and encryption key himself and dreads vetting four hundred operators one by one.

He may not have to. Enterprise Frontier Safeguards (EFS), in beta for customer traffic on select models, has a lighter path for this case. It applies when end users can't send open-ended prompts for open-ended output and the vendor holds the key and bucket. On Claude Platform there is then no eligibility check, and one user profile serves the whole application. A user profile is an API record that lets Anthropic tell one customer's or application's requests apart from others, and each request carries its ID.

The exception is cloud platforms, including Claude Platform on AWS. There he asks his account team before taking this path.